**`match event.type` in a session-level preview (Python SDK, Claude Managed Agents beta)**

`match event.type` dispatches five event types in a session-level preview loop: `event_start`, `event_delta`, `agent.message`, `span.model_request_end`, and `session.status_idle`. The loop sits inside the context manager from `client.beta.sessions.events.stream`, which is opened with `event_deltas=["agent.message"]` before `client.beta.sessions.events.send` delivers the `user.message`. The `...` bodies below are placeholders.

```python
with client.beta.sessions.events.stream(
    session.id, event_deltas=["agent.message"]
) as stream:
    client.beta.sessions.events.send(
        session.id,
        events=[
            {
                "type": "user.message",
                "content": [{"type": "text", "text": "Summarize the changelog."}],
            },
        ],
    )
    for event in stream:
        match event.type:
            case "event_start":
                ...
            case "event_delta":
                ...
            case "agent.message":
                ...
            case "span.model_request_end":
                ...
            case "session.status_idle":
                break
```